# How to archive a federation issuer with curl

These steps archive a federation issuer, the Claude API's record of an external OIDC identity provider used for workload identity federation, through the beta Archive Federation Issuer endpoint.

**1. Get the right credential.** The endpoint wants an OAuth access token that carries the `org:admin` scope. One way to get it is this login command:

```bash
ant auth login --scope org:admin
```

A workload identity federation rule is the other source of such a token. An Admin API key will not be accepted.

**2. Find the issuer's ID.** The only path parameter is `federation_issuer_id`, a string that identifies the issuer to archive. An ID has a form like `fdis_01SDCCSbTxrXDpWc1phhtcfK`. Put it in the shell variable `FEDERATION_ISSUER_ID`.

**3. Send the request.** The call is a POST with nothing in its body:

```bash
curl https://api.anthropic.com/v1/organizations/federation_issuers/$FEDERATION_ISSUER_ID/archive \
    -X POST \
    -H 'Content-Length: 0' \
    -H 'anthropic-version: 2026-10-21' \
    -H "Authorization: Bearer $ANTHROPIC_API_KEY"
```

The variable name `ANTHROPIC_API_KEY` can mislead. For this call it must hold the `org:admin` OAuth access token from step 1, which travels in the `Authorization` header as a bearer token.

**4. Adjust the optional headers if needed.** Two headers are optional on this endpoint. `anthropic-version` is a string, set to `2026-10-21` in the command above. `anthropic-beta` is an array of AnthropicBeta values, and the command above does not send it.

The request succeeds only when no live (non-archived) federation rule still references the issuer, so deal with those rules before step 3.